`source.type` on a Claude API image content block states where the image comes from. Two values are used with the TypeScript SDK. The value `"url"` points to an image reachable at a web address, given in the `url` field. The value `"base64"` embeds the image data in the request itself, which suits a local file, and comes with `media_type` and `data` fields.

```typescript
// image at a URL
{ type: "image", source: { type: "url", url: "https://example.com/image.png" } }

// embedded data; imageData is a base64 string
{ type: "image", source: { type: "base64", media_type: "image/png", data: imageData } }
```